A city government deploys Claude Desktop from the Microsoft Store. Its administrator wants GIS analysts to reach map servers through the secure shell program installed on Windows, and some analysts sign in with passwords.

In the Microsoft Store app, the built-in SSH client connects SSH remote sessions unless `sshTransport` (Claude Desktop 1.52386.0 or later) is `system-openssh`, which selects the device's OpenSSH client. That value brings two limits:

* The Store app can't ask for a password, a one-time code, or a key passphrase. Analysts need a sign-in method with no prompt, such as a key held by the SSH agent.
* The app can't ask about a host key that isn't on record. Each analyst should connect to each host once from a terminal before adding it in the app.

The password users must change their sign-in method before the switch.